An illustrator selling printable wall art filled in his Etsy tags quickly when he first posted the listing and has not touched them since. He suspects the best-performing prints use words he never thought of.

The `find-tag-gaps` skill answers that suspicion. It belongs to Competitor Shop Tracker for Etsy, a plugin in the Claude marketplace, and it finds tags that top Etsy listings share and that the seller's own listing does not use. Both conditions apply: a tag counts as a gap when top listings have it in common and the illustrator's listing lacks it.

He would use the skill when asking what tags competitors use, which tags are missing from his listing, or when he wants his tags compared with those of top listings. Those are the cases that `find-tag-gaps` is meant for.